**Q: Suppose the token our CI uses to trigger a Claude Code routine leaks. Could someone use it to read things in my account or run my other routines?**

They could not. The bearer token for the experimental routine fire endpoint (`POST /v1/claude_code/routines/{routine_id}/fire`) is scoped to a single routine, meaning one saved configuration of prompt, repositories and connectors in Claude Code on the web. A compromised token can only trigger that routine. It grants no read access, no access to other routines, and no access to account data.

This is narrower than Claude Platform credentials, which are scoped to a workspace or organization. The holder could still start runs of that one routine, and those sessions draw down your Claude Code subscription usage. To cut off a leaked token, revoke it in the routine's API trigger settings at claude.ai/code/routines.